# Exercise and solution: count packed items with Claude and Go

**Task.** Using the beta tool runner in the Claude Go SDK, which runs tools automatically when Claude calls them, let Claude Opus 5.6 multiply a number of boxes by the items in each box.

**Solution.**

```go
package main

import (
	"context"
	"fmt"
	"log"

	"github.com/anthropics/anthropic-sdk-go/v2"
	"github.com/anthropics/anthropic-sdk-go/v2/toolrunner"
)

type CountItemsInput struct {
	Boxes  int `json:"boxes" jsonschema:"required,description=Number of boxes"`
	PerBox int `json:"per_box" jsonschema:"required,description=Items in each box"`
}

func main() {
	client := anthropic.NewClient()
	ctx := context.Background()

	countItems, err := toolrunner.NewBetaToolFromJSONSchema(
		"count_items",
		"Multiply boxes by items per box.",
		func(ctx context.Context, input CountItemsInput) (anthropic.BetaToolResultBlockParamContentUnion, error) {
			return anthropic.BetaToolResultBlockParamContentUnion{
				OfText: &anthropic.BetaTextBlockParam{Text: fmt.Sprintf("%d", input.Boxes*input.PerBox)},
			}, nil
		},
	)
	if err != nil {
		log.Fatal(err)
	}

	runner := client.Beta.Messages.NewToolRunner(
		[]anthropic.BetaTool{countItems},
		anthropic.BetaToolRunnerParams{
			BetaMessageNewParams: anthropic.BetaMessageNewParams{
				Model:     anthropic.ModelClaudeOpus5_6,
				MaxTokens: 1024,
				Messages: []anthropic.BetaMessageParam{
					anthropic.NewBetaUserMessage(anthropic.NewBetaTextBlock(
						"How many items are in 14 boxes of 36?",
					)),
				},
			},
		},
	)

	for message, err := range runner.All(ctx) {
		if err != nil {
			log.Fatal(err)
		}
		fmt.Println(message)
	}
}
```

**Marking guide.** Award a point for each of these:

1. Both SDK packages are imported. The client lives in `github.com/anthropics/anthropic-sdk-go/v2`, and the tool helpers live in its `toolrunner` subpackage. The client comes from `anthropic.NewClient()` and the context from `context.Background()`.
2. `toolrunner.NewBetaToolFromJSONSchema` gets three arguments in order: name, description and handler. No schema is passed, because the SDK reflects on the handler's input struct. The error returned beside the tool is checked.
3. The handler accepts a `context.Context` plus the typed struct, and hands back an `anthropic.BetaToolResultBlockParamContentUnion` and an `error`. The product is a number, so `fmt.Sprintf("%d", ...)` turns it into text for `OfText`.
4. `Model`, `MaxTokens` and `Messages` are nested in the `BetaMessageNewParams` field of `anthropic.BetaToolRunnerParams`, and the tools are collected in a `[]anthropic.BetaTool` slice.
5. The user turn is a text block from `anthropic.NewBetaTextBlock` wrapped in `anthropic.NewBetaUserMessage`.